The KitScout plugin, according to its Claude Marketplace listing, does two kinds of work with agent tools, a term that covers things such as MCP servers and plugins. For each step of a project, it finds the right MCP server, skill or plugin and verifies it. It also checks the agent tools that the user already has, which it does when the user asks.